**What comes after the first Claude Enterprise rollout**

Once Claude Enterprise has been deployed to its first users, the administrator's attention turns to different goals. Usage has to spread further, people inside the organization have to take ownership, and the value of Claude has to be shown to last across the whole organization. Anthropic groups these three goals under the name Scaling Adoption, which is Phase 4 of a four-phase deployment that opens with Technical Setup.